The owner of a van service that drives patients to appointments is looking for Iowa Medicaid's billing manual for rides and finds none. The fraud-detection skill in Anthropic's anthropics/healthcare repository noted the same gap in `STATES.md`, its checklist of state Medicaid policy sites. Non-emergency medical transportation (NEMT) is brokered in Iowa, and the state has no fee-for-service manual for it.

The checklist records brokered transportation in South Carolina, Arkansas (written as NET), Rhode Island, Delaware and the District of Columbia as well, with MTM named for DC. South Carolina and Delaware, like Iowa, have no NEMT manual, and Delaware's service is described as managed-care brokered.

Alabama's row reports a related gap and its workaround. The provider manual there has no ambulance/NET billing chapter, so Alabama Admin Code 560-X-18 was used instead.